An attacker using model-assisted code analysis will find shared service-account passwords, embedded credentials and static API keys early, so Anthropic's Zero Trust for AI Agents guide advises regarding all three as compromised already. To limit how far a stolen credential can reach, it has each agent carry its own cryptographically authenticated identity, rooted in hardware wherever that is possible. This advice opens Phase 6 of the guide's agent implementation workflow, which deals with protecting agent credentials.